**Still on Claude Opus 4.1 through Vertex. Is that fine, and when did `claude-sonnet-5-5` get added?**

As far as I know Opus 4.1 is in good standing, but I'd like to try the newer Sonnet from my TypeScript app.

**Answer:** Your information on Claude Opus 4.1 is out of date. The Anthropic TypeScript Vertex SDK marked Claude Opus 4.1 as deprecated in version 0.17.0, released on 2026-06-05. As for the Sonnet model, the SDK added `claude-sonnet-5-5` in version 0.20.0, released on 2026-09-28. Since 0.20.0 came after 0.17.0, an upgrade to pick up `claude-sonnet-5-5` also takes you past the release that deprecated Claude Opus 4.1.